**Turning a pile of competitor screenshots into scored findings**

Priya, a product designer at a meal-delivery startup, has a desktop full of screenshots from two rival apps and a review meeting coming up. Her notes so far read "their onboarding feels smoother," which nobody can act on or check.

Claude Cowork fits this job. Claude Academy has a design use case for it called "Competitive teardown and heuristic audit," listed at about 10 minutes. A heuristic audit scores each screen against a fixed list of usability principles, and the result here is a heuristic-scored teardown of competitor flows with evidence behind it. Priya puts the screenshots, her own current screens and her rubric into one folder, gives Claude access to it in the Claude desktop app, and asks for the audit. Every score points at a frame in that folder.